Noor runs a small company with an app for Zoom, and a customer has written in to ask what their account is entitled to. She wants her support dashboard to look this up.

The Zoom Marketplace API offers two read operations for entitlements, both listed under the App tag by the Zoom plugin in Anthropic's `knowledge-work-plugins` repository:

```
GET /marketplace/monetization/entitlements
GET /marketplace/users/{userId}/entitlements
```

The first gets app user entitlements, with the operation ID `getAppUserEntitlementRequests`. The second gets a user's entitlements, with the operation ID `getUserEntitlementRequests`, and it identifies that person by the `{userId}` in its path.

For the dashboard, Noor's developer prefixes either path with the base URL `https://api.zoom.us/v2`. The plugin notes that scopes are defined per operation, so the exact ones should be confirmed on each Zoom API Hub operation page first.